**Q: What's the exact config to stamp an email and a directory ID onto every Claude Code telemetry event? We use API keys.**

Set `OTEL_RESOURCE_ATTRIBUTES` under `env` in the managed settings file, as comma-separated `key=value` pairs:

```json
{
  "env": {
    "OTEL_RESOURCE_ATTRIBUTES": "enduser.id=jdoe@example.com,enduser.directory_id=S-1-5-21-..."
  }
}
```

Here `enduser.id` carries the user's email address and `enduser.directory_id` carries the directory ID, and both are added to each OpenTelemetry event. Set the value per user, and keep any team attributes in the same string. You need this because with a direct API key, as with Amazon Bedrock, Google Cloud's Agent Platform, or Microsoft Foundry, Claude Code's `user.id` attribute identifies only the installation.